Passengers ask a ferry operator's assistant about sailing delays. Since the server upgrade, the assistant can no longer open the harbor notices page named in its standing instructions, and the provider's invoice for other page lookups has crept up.

Both symptoms trace to `web_fetch`, the tool that retrieves web pages, in self-hosted Claude Managed Agents 0.20.0. That release made the tool fetch only URLs from certain sources, and a system prompt isn't one of them. The fix is to send the harbor address in a user message, for example as part of the first message that the app posts to the session.

The release also added an extra model request to every `web_fetch` call, and the inference provider bills it. That explains the invoice, and the ferry operator should count it when estimating the cost of each fetch.